While reviewing a colleague's pull request, Henrik notices two scripts that fetch group membership for their Claude Enterprise organization. One sends a header with a date in it and the other does not. He wants to know whether the second script is missing something required.

Both scripts call List RBAC Group Members, an endpoint of the Claude API's RBAC Groups API, which is open to Claude Enterprise organizations only. The dated header is `anthropic-version`. For this endpoint it is a string and it is optional, so the script that omits it is not skipping a required header. To make both scripts match the API reference example, Henrik can send the value used there, `2026-10-21`:

```bash
curl https://api.anthropic.com/v1/organizations/rbac_groups/$RBAC_GROUP_ID/members \
    -H 'anthropic-version: 2026-10-21' \
    -H "Authorization: Bearer $ANTHROPIC_API_KEY"
```